**Rotate token** and **Archive** are separate Claude Console actions on an MCP tunnel, the Claude Platform research preview feature that routes traffic to MCP servers in your private network. The tunnel token is the secret that the tunnel stack, the software running inside your network, dials in with. **Rotate token** invalidates the current token and issues a new one, and it does not sever cloudflared connections that are already established. **Archive** stops the tunnel from accepting connections immediately, and it is permanent.